A grocery price monitor labels its browser tabs by position: first tab, second tab, third tab. After one closes, the labels shift, and the name that meant the dairy page now points at the bakery page.

In the browser use tool (`browser_toolset_20260801`), Claude addresses tabs by `tab_id`, and your application assigns those values when it lists tabs in a `browser_state` block. Any stable string works. Two ready options are your automation library's page identifier and your own counter.

One rule constrains the choice: don't reuse a `tab_id` while a tab with that identifier is still listed as open in an earlier result. Position-based labels hand an existing identifier to a different tab. A counter that only increases avoids the problem: the monitor names tabs `tab-1`, `tab-2`, `tab-3`, keeps each name with its tab, and gives the next new tab `tab-4`.